`continuation(content)` is a Python SDK helper for fallback credit (Claude Messages API beta `fallback-credit-2026-07-01`) that turns refused content into an assistant message. It filters out `tool_use` blocks and replaces a final `text` block with a right-stripped copy.

```python
def continuation(content: list[BetaContentBlock]) -> BetaMessageParam:
    blocks = [block for block in content if block.type != "tool_use"]
    if blocks and blocks[-1].type == "text":
        blocks[-1] = blocks[-1].model_copy(update={"text": blocks[-1].text.rstrip()})
    return {"role": "assistant", "content": blocks}
```

Append the result with `messages = [*messages, continuation(response.content)]` only if `details.fallback_has_prefill_claim` is true, where `details` is `response.stop_details`. Then retry on the fallback model with `details.fallback_credit_token`.